A finance analyst at a logistics company is drafting next year's software budget. She has a single line for the company's AI assistant, a flat amount multiplied by headcount, and she wants to know whether that number will hold. For a Claude Enterprise plan, one line is not enough, because the bill has two parts. The first is a fixed seat fee, which pays for access to the platform. The second is usage, charged on top of the seat fee according to what the team actually consumes. She should therefore budget the seat fee as one item and add a second, variable item for consumption, since a busier team raises the usage charges. Her forecast also needs a caveat: Anthropic can change Enterprise prices and plans at its discretion, so the figures are not guaranteed to stay the same.